**Why a conversation shows up twice after two imports**

Seeing two copies of one conversation in Claude Desktop, one matching the web app and one holding newer messages, can mean that you continued it on your old computer before exporting. Otherwise, a conversation present in both imports is listed a single time, provided you chose **Import as my own**. This happens when a new computer gets both the zip file import and the Claude for Government Web import, a combination that is allowed.